**Does Claude Code run on Alpine Linux?**

*Our containers are all Alpine. A colleague told me Claude Code doesn't support musl-based distros at all. Still true?*

Your colleague is describing the situation before August 11, 2025. On that date, Claude Code 1.0.73 added Linux support for Alpine and for musl-based distributions. The support came with one condition: it required a separate ripgrep installation. Ripgrep is the search tool, and on Alpine and other musl-based distributions that release expected you to install it yourself in addition to Claude Code. If you are building an image around Claude Code 1.0.73 on one of these distributions, the ripgrep install is part of the setup.